**Q: Anthropic's review of our Sign in with Claude app came back as Not approved. What does that status mean, and how do we try again?**

**Not approved** means only your test users can sign in to the OAuth app. To request another review, contact Anthropic support.

For the full picture: after you submit, the status reads **In review**, unless Anthropic approves the app at once, and test users keep their access while you wait. Anthropic usually sends the result by email to the person who published the app, so that's the inbox to watch. The other outcome is **Active**, which opens sign-in to any Claude user. Sign in with Claude is a beta service, and its behavior can change.